Null and `[]` mean different things for the content in Cowork's OpenTelemetry export. With `[]`, no kind of content may be included. With null, no organization list was saved, and the choice falls to each device's configuration or, on a device without one, to Cowork's default. A saved list can name `userPrompts`, `toolDetails`, `toolContent`, `rawApiBodies` and `assistantResponses`, and any list containing `userPrompts` also contains `assistantResponses`. In the Compliance API's effective organization settings response, this value belongs to `cowork_otlp_content_capture`.